The owner of a small bakery takes cake orders by email, but more and more customers write on WhatsApp and Instagram, and his staff talk in Slack. He asks whether an assistant that reaches his mailboxes can reach those conversations too.

The listing for Mailopoly, a plugin in the Claude marketplace on claude.com, says it can, on one condition. Mailopoly gives an AI assistant a user's email accounts through a single connection. According to the listing, that same connection also covers Slack, Teams, WhatsApp, Instagram, Messenger, TikTok and X messages when business channels have been added to the user's plan. WhatsApp, Instagram and Slack are all among those seven services. The baker therefore needs business channels on his plan first, since the listing ties message coverage to that addition.